**Questions and answers: using Claude for responsive web design**

*Where does Anthropic describe this workflow?*
It appears in "Build responsive web layouts", published on claude.com on October 10, 2025. The article covers Claude apps and Claude Code and is summarized as "Generate responsive designs that work across all devices, without the trial and error."

*Why is testing on real devices not a complete answer to layout bugs?*
Anthropic's article credits device testing with catching many real-world rendering issues but calls it time-consuming. Running each layout change past six or eight devices slows the development cycle, and users have hundreds of device and browser combinations, so some edge cases go uncaught.

*What does a layout request to Claude.ai look like?*
The developer describes the layout in ordinary language. The article's landing-page example reads: "Create a product landing page with fixed header, hero section, three feature cards, and footer. Cards should display in a row on desktop and stack on mobile."

*What comes back?*
The article says that Claude.ai returns working code with viewport meta tags, mobile-first CSS and semantic HTML, which the developer can adapt to a project. For the landing-page request, it adds that the generated code carries comments explaining the choice of breakpoints (the viewport widths at which styles change) and the layout decisions.

*Which tool is meant for a large existing codebase?*
That is the role given to Claude Code, a command-line tool built for refactoring responsive layouts in large codebases. It analyzes existing stylesheets across the project, identifies viewport-specific issues and implements fixes directly in the files. The October 2025 article lists npm installation and API access as its requirements.